A developer can end up with two MCP server entries named `rooms` in one repository: a personal one added with `--scope user` and the team's, added with `--scope project`. In an interactive Claude Code session, the personal entry runs as long as the team's entry is unapproved. After approval, the team's entry takes over. Only one same-named entry is ever used, and Claude Code picks it by scope order: local first, then project, then user.